**Is there one file-deletion event for Claude projects with a success flag, or do I need to watch two things?**

You need two activity types, because the outcome is expressed in the type. In the Compliance API activity feed (`GET /v1/compliance/activities`), `claude_project_file_deleted` (object name `ClaudeProjectFileDeleted`) records that a file was deleted from a Claude project. It has the required `claude_file_id` and the required `claude_project_id`, the tagged ID of the project the file was deleted from, like "claude_proj_01HX...".

When a request to delete a file from a Claude project fails, the type is `claude_project_file_deletion_failed` (object name `ClaudeProjectFileDeletionFailed`). The `activity_types[]` query parameter takes an array, so a single request can ask for both types.